A physical phone that does not show up for debugging a Zoom Video SDK Flutter app calls for two checks: whether the phone trusts the host, and whether USB or Wireless debugging is turned on. The trigger for them is an empty result from `adb devices`. They open the "ADB connection issues (physical device)" entry in the Flutter troubleshooting guide of the partner-built Zoom plugin for Claude.